In an escape-room design app, the cheap model is told to print `STUCK` whenever a puzzle chain gets tangled. The backend watches for that word, halts, sends the draft to a smarter model, pastes the reply into a new prompt and starts again. The developer would like to delete all of it.

The Claude API's advisor tool covers this pattern. It is a server-side tool in beta that lets an executor model, the top-level `model` on the request, receive strategic guidance from a more intelligent advisor model in the middle of generation. Its type is `advisor_20260301` and its name is `advisor`:

```json
{
  "type": "advisor_20260301",
  "name": "advisor",
  "model": "claude-opus-5-5"
}
```

The `model` field here names the advisor. It must be at least as capable as the executor, and an invalid pairing returns `400 invalid_request_error`.